**Q: With Claude Enterprise Inference hooks, is it only on or off, or can we watch verdicts without blocking anyone?**

There are three enforcement states, and one of them lets you watch. They result from two settings, **Enforce verdicts** and **Mode**:

- **Off:** **Enforce verdicts** is off. Your AI security server, which returns the allow or deny verdicts, is never contacted and nothing is inspected.
- **Shadow:** **Enforce verdicts** is on and **Mode** is **Shadow mode**. The server receives what you chose to check and returns verdicts, but a deny blocks nothing.
- **Enforcing:** **Enforce verdicts** is on and **Mode** is **Allow the request** or **Block the request**. A deny blocks the request.

Note that **Allow the request** still counts as enforcing. For observation only, use Shadow.